**Something to study before writing your own driver**

Writing a driver for the SDK browser toolset (in beta in the Python and TypeScript SDKs) is easier after seeing a small one. Anthropic publishes a minimal version in both languages that talks to Chromium over the Chrome DevTools Protocol. It serves as an example only and shouldn't be deployed as production code. The files are on GitHub, in the `browser-toolset` directory of the `anthropics/claude-quickstarts` repository.